**Why is there no `incomplete_redacted_thinking`?**

*I'm generating log labels for paused Claude responses by prefixing `incomplete_` to every block type I know of. One label, the one for `redacted_thinking`, never shows up.*

That type doesn't exist. In the Resumable Messages beta, a `redacted_thinking` block has no incomplete counterpart, so a response that stops inside one returns an empty `incomplete_content` list.

The items of `incomplete_content`, the field that shows a paused response's unfinished block, currently use six types:

- `incomplete_text`
- `incomplete_thinking`
- `incomplete_connector_text`
- `incomplete_tool_use`
- `incomplete_server_tool_use`
- `incomplete_mcp_tool_use`

Build your labels from those six instead of deriving them from block names. New types can be added, so give your logger a fallback label for a value it doesn't recognize.